The retail boutique example of the content-strategy skill, in Anthropic's Small Business plugin, ends with two steps taken in order. First the finished brief goes to the owner for approval with the question "Does this feel right? Anything to adjust?" Once the owner approves, the brief is passed to another skill, `social-content-engine`, which generates social posts, emails and graphics for the next 30 days.